Zoom Phone Outbound Calling scopes are divided into four levels in the Zoom plugin's granular OAuth scopes reference (anthropics/knowledge-work-plugins). Each level has its own resource name, the third part of a scope such as `phone:write:user_outbound_calling_rule:admin`. The account level uses `outbound_calling_rule`, except for reads, which use `list_outbound_calling_rules`. The site level uses `site_outbound_calling_rule`, the user level uses `user_outbound_calling_rule`, and the common area level uses `common_area_outbound_calling_rule`.